Four project types are available when a scientist's work is categorized for impact: Basic Science, Technology Development, Invention and Custom. The choice comes with a rationale, and the X-axis and Y-axis metrics are each named and defined. If the metric is a custom one, the write-up also states why standard metrics don't fit. These entries belong on page 1 of the Impact Assessment Document, which the Optimization Function Selection skill in Anthropic's bio-research plugin tells Claude to produce.